**How do I see what a workflow run consumed? The run events have no usage numbers.**

Read usage from the run's threads. In Claude Managed Agents (beta), the events of a dynamic workflow run carry no usage figures, but each of the run's threads reports its own `usage`. A thread is one agent's context-isolated event stream within the session, and you can list a session's threads with `GET /v1/sessions/{sid}/threads` or retrieve one with `GET /v1/sessions/{sid}/threads/{tid}`.

The missing figures on run events don't mean the work goes uncounted. A run's model requests count toward the session's usage and toward the session's budget, so a run's spending can bring the session to its budget.